**CMEK target workspace: one requirement, one recommendation**

A customer-managed encryption key (CMEK) on Claude Platform is attached to a workspace, and the choice of workspace comes with a requirement and a recommendation. The requirement is that the workspace retains data. The recommendation is that it be new, because anything the workspace already stores stays under Anthropic's key after your key is attached. The attachment can't be undone, so settle the choice before making the Admin API call.